Questions about which platforms Adspirer Marketing Analytics supports, its pricing and plans, the usage quota, connections or troubleshooting concern the product itself. Adspirer's Claude marketplace plugin has a skill for exactly these questions, and it answers them from current documentation. The name of that skill is `adspirer-analytics-product-help`.